**What is `connection_token_workspace_id`, and why should I care?** *It turned up in our Claude OAuth app's settings. I guessed that it points at a workspace on the customer's side.*

It is the API's name for your app's default workspace. In Claude Platform OAuth (beta), the access token of a `billing:attribution` connection, which bills Claude API requests to a customer, authenticates as your app's operator service account in that default workspace.

The setting matters because tokens depend on the workspace they run in. If that workspace is archived, the connection's tokens are revoked. The current access token is included, so it doesn't survive until its normal expiry. Before anyone archives a workspace, check whether customer connections' tokens run in it.